**My notes say that Claude Mythos 5.1 has classifier refusals "on AWS". That covers Claude Platform on AWS too, doesn't it?**

No. Claude Mythos 5.1 is listed for both Amazon Bedrock platforms, but no Claude Mythos model is listed for classifier refusals on Claude Platform on AWS.

Classifier refusals are responses in which a safety check declined the request and `stop_reason` is `refusal`. On Claude Platform on AWS they are available through the Messages API for nine models. Three are Fable models: Claude Fable 5.2, Claude Fable 5.1 and Claude Fable 5. Three are Opus models: Claude Opus 5.6, Claude Opus 5.5 and Claude Opus 5. Claude Sonnet 5.6, Claude Sonnet 5.5 and Claude Haiku 5.5 complete the set.